Work that Claude does in Slack on a schedule still gets an owner in per-user cost reports. A Claude Enterprise organization that groups the Analytics API's beta cost endpoint by `claude_tag_user_id` finds that spend under the Slack user who originally set the schedule up, or in the null row for unattributed spend when that creator can't be identified. This is how Claude Tag attributes scheduled routines.